**When Claude recommends an app's connector to me, did that company pay for the spot? I've gotten cynical about "recommended" lists everywhere else.**

The company didn't pay. Claude doesn't take payment to recommend any connected app, and there are no sponsored rankings, no paid placements, and no advertising. In the Connectors Directory, the catalog of MCP servers shared by claude.ai, Claude Desktop, Claude Mobile, Claude Code, and Cowork, ranking is based on usage, in a way similar to other app stores. A connector's position reflects use, and a provider can't buy a higher one.